The last two reconnect steps for a Claude Managed Agents session with async tools (beta) deal with calls that still wait on the client. First, the client checks them against its own record of calls it started and doesn't start a recorded call again. It sends the result when it has one, or an error result saying the outcome is unknown if the work was lost. Then it answers what is left. A custom tool call it already allowed still shows `ask`, so the client runs it and returns a custom tool result without another confirmation.